`client.beta.sessions.events.send` in the Python SDK delivers a decision on a paused tool call in Claude Managed Agents (beta). Inside the stream loop, each tool-use event is checked, and `confirmed` is the set of IDs already confirmed in this session:

```python
if event.evaluated_permission == "ask" and event.id not in confirmed:
    client.beta.sessions.events.send(session.id, events=[{
        "type": "user.tool_confirmation",
        "tool_use_id": event.id,
        "result": "allow" if approve(event) else "deny",
    }])
    confirmed.add(event.id)
```

The developer writes `approve()`. It asks a person or applies the application's own rule, and it should deny when the session is unattended.